The Model Context Protocol (MCP) defines three core primitives that a server can offer: tools, resources and prompts. What separates them is who is in control. Claude, the model, controls tools. The application controls resources, and the user controls prompts. Knowing the controlling party for each primitive is the key to understanding its purpose in an application built on an MCP server.